**Repeated cache invalidation from tool result clearing**

An agent on the Claude Messages API that combines async tools with context editing may invalidate its prompt cache again and again. The cause is that clearing skips async calls and their results, finished or not, so the prompt can stay above the default `input_tokens` trigger. In that state, every fresh ordinary tool result can make `clear_tool_uses_20250919` remove an older one, and each removal invalidates the cache. Clearing in larger batches addresses this, and the setting for it is `clear_at_least`.